Whether Claude can be stopped from making several tool calls per response depends on which Claude Platform API is used. Managed Agents keeps parallel tool use on at all times. The Messages API starts with it enabled but lets a request switch it off through a field nested in `tool_choice`:

```json
{"tool_choice": {"type": "auto", "disable_parallel_tool_use": true}}
```

This request fragment shows the field, `disable_parallel_tool_use`, in its required position.